Navigating complex regulations, managing real-time risk and protecting customer assets, all while improving business outcomes: building systems that meet these demands is where most organizations face their real difficulty with AI agents, rather than in adoption itself. This is the position Anthropic took in its October 30, 2025 article "Building AI agents for financial services".